MCP events in Claude Code were announced as a beta in a Claude changelog entry dated December 15, 2026, titled "MCP events are now in beta in Claude Code." MCP stands for Model Context Protocol. The entry presented the feature as a test: "We're testing a way for Claude Code to react to events from MCP servers, and we'd like your feedback."